**If a certificate authority gets revoked on our Claude Enterprise MCP tunnel, is there a grace period? Can we simply put it back?**

There is no grace period. Once a certificate authority (CA) is revoked, requests fail immediately on any install of the tunnel that still uses it. They keep failing until one of two things happens: an Owner adds the CA again, or you replace it.

Putting it back has a firm limit. Never add a CA again if its key could be exposed. In that case, replacement is the remaining way to get requests working. Because the failure is immediate, the leak response has the engineer list every CA that a proxy might still serve before the Owner revokes an unknown certificate.